Why did the smart-home agent dim the wrong lights? Its developer opens the saved conversation in the eval report to find out and meets a text bubble with `{"type": "tool_use", ...}` printed inside it.

The Transcripts tab of the claude-api skill's full eval report viewer (`build-report.mjs`) lays out a correct trace in parts. The system prompt is a collapsible card, user and assistant turns have distinct bubbles, and tool calls and tool results get cards of their own.

Three symptoms point to the same fault: one giant blob of text, missing turns, or tool-call JSON rendered literally. Each means the trace writer, the part of the eval runner that saves conversations, emits the wrong format. The developer corrects the trace writer and rebuilds `report.html`. Clicking into at least two examples is the check to make before the report goes to anyone else.